The csharp-lsp plugin for Claude Code requires .NET SDK 6.0 or later. This is the only item under "Requirements" in the plugin's README in Anthropic's claude-plugins-official repository. csharp-lsp is a C# language server plugin that provides code intelligence and diagnostics for `.cs` files, and its README links to the .NET SDK download page at https://dotnet.microsoft.com/download.